**Claude Code CLI and screen readers**

The Claude Code CLI (command-line interface) can be used with a screen reader, which is assistive software that reads on-screen text aloud or sends it to a braille display. The CLI is the terminal form of Claude Code, where Claude helps write, review, and ship code. Guidance appears in the Claude Help Center article "Use Claude Code CLI with a screen reader."